**How usage is filed under Chat and Cowork unified**

On Claude Enterprise plans, the new unified Claude experience joins chat and Cowork in one conversation, and admin settings list it as Chat and Cowork unified. It changes where usage appears in reports without changing what the organization pays. Pricing remains usage-based, and the spend controls already in place continue to apply, including spend limits set for the organization, for a group, or for a single member.

Reports give the unified experience its own line. Once a member has access, three kinds of activity move to that line: chats, cloud sessions, and use of the Cowork desktop app. The line works like a new folder for the same work, so counting and billing are identical to before. Products such as Claude Code and Claude in Chrome are still reported under their own names.

The deciding question is whether the member had access at the moment the usage happened. Counting is done member by member, so an organization that enables the experience for a few roles first can see Chat, Cowork, and Chat and Cowork unified all carrying usage on a single day.

History is not relabeled. A member's unified data begins on the day access is first granted, and anything earlier remains under Chat or Cowork. The same holds in reverse: after an admin turns the experience off, usage already recorded keeps the Chat and Cowork unified label, while new usage returns to Chat and Cowork.

Members can check their own share. Those on usage-based seats find it on their usage page under the name Chat and Cowork unified.